**What goes into a Cowork project?**

*What can I actually put in one, and is it locked once I create it?*

Nothing is locked; you can change every part after creation. A Cowork project bundles six items:

- **Description**: what the project is for.
- **Folders**: one or more local folders that Claude can read and write during the project's sessions.
- **Instructions**: standing guidance that applies to every session in the project.
- **Links**: reference URLs, such as documents, dashboards and repositories, that Claude can consult.
- **Projects from Chat**: projects you made in Chat on claude.ai, whose knowledge the Cowork project can draw on.
- **Memory**: a store scoped to this project that persists across sessions.